**Q: TypeScript Agent SDK: can I add context to the conversation without Claude replying?**

Yes. Put `shouldQuery: false` on the `SDKUserMessage`. The message goes into the transcript, but no assistant turn starts, so you don't spend a model call on it. It is held and then merged into the next user message that does start a turn.

A typical use is passing along the output of a command your app ran outside the agent:

```typescript
const context: SDKUserMessage = {
  type: "user",
  message: { role: "user", content: "Build output: 2 warnings, 0 errors" },
  parent_tool_use_id: null,
  shouldQuery: false,
};
```

Don't wait for a reply to this message itself; the next turn comes from a later message that triggers one.